`anthropic_workspace`, a resource of the Anthropic Terraform provider, creates a workspace in the provider block's `aws_region` when the block targets Claude Platform on AWS (`platform = "aws"`). Using the new workspace takes two configurations. Apply the resource in the first one, then put the resulting workspace ID in the provider block of the second.

```hcl
resource "anthropic_workspace" "research" {
  name = "research"
}
```